**Worked Example: Cutting Unproductive Spend with Windsor.ai for Search Ads**

Suppose a marketer with connected Google Ads and Yahoo! JAPAN Ads accounts notices that CPA (cost per acquisition) has climbed. The marketer uses the Windsor.ai for Search Ads plugin in Claude, which offers per-platform reports, a search terms report and a wasted spend report. The figures below are hypothetical.

**Diagnosis.** Explaining a rise in CPA is multi-step work, which is what the `search-ads-analyst` agent is for. It operates across Google Ads, Microsoft Ads (Bing Ads) and Yahoo! JAPAN Ads, and a fall in conversions is another problem it is meant to diagnose. The plugin also lets the marketer compare campaigns and look at Quality Score, impression share and budget pacing.

**Ad groups.** Next the marketer runs `/wasted-spend`, which looks at ad groups on Google Ads, Microsoft Ads and Yahoo! JAPAN Ads. An ad group qualifies if it spends without converting or if it costs more than twice the account's cost per conversion. With an account figure of $40, twice that is $80:

- Ad group A spent $300 with no conversions, so it qualifies.
- Ad group B costs $95 per conversion, so it qualifies.
- Ad group C costs $70 per conversion, so it meets neither test.

Fixes are made only after the marketer approves them.

**Search terms.** Finally, `/search-terms` lists the terms that spend without converting. This command covers Google Ads or Microsoft Ads, so here it applies to the Google Ads account. After approval, the terms are added as negative keywords, meaning terms for which the ads should stop appearing.